# How to review the attachments in a deployment's opening user message

The Anthropic Terraform provider, currently a public beta, offers the `anthropic_beta_deployments` data source for listing deployments. A deployment's `initial_events` are sent to each session immediately after creation, and a user message among them can include documents and images. All attributes below are read-only and sit under `items.initial_events.user_message.content`.

1. **Read each document's labels.** A `document` block has three attributes. The `title` is the document's title, `context` is additional context about the document for the model, and `source` is the source of the document data.

2. **Check for Base64 data.** Under `document.source.base64`, the string `data` contains the Base64-encoded document data. Its companion `media_type` gives the MIME type of the document, such as "application/pdf".

3. **Check for an uploaded file.** The string `document.source.file.file_id` is the ID of a file that was uploaded previously.

4. **Check for plain text.** The string `document.source.text.data` holds the plain text content. It shares the name `data` with the Base64 variant, but `media_type` is listed only under `base64`.

5. **Check for a link.** The string `document.source.url.url` is the URL of the document to fetch.

6. **Turn to the images.** An `image` block has exactly one attribute, `source`, the source of the image data. Step 1 has no equivalent here, since `title` and `context` are attributes of document blocks only.